Immersive mode and camera mode in the Zoom Apps Layers API have different intended uses, according to the Zoom plugin's camera mode example. Immersive mode, which controls the entire meeting view, is meant for custom layouts. Camera mode, which touches only the user's own camera feed, is meant for personal overlays and branding. The example illustrates the camera case with a branded frame that has a transparent center and a company-name bar, and with a name tag overlay showing a person's name and title.